When a person asks for an old photo to be restored, a blurry one to be unblurred or sharpened, or a noisy one to be enhanced, a skill in the Claude marketplace is meant to handle the request. What the person receives is a finished file, produced using Image Enhancer by MegaScenes. The skill written for these requests is image-enhancer, which comes as part of the Image Enhancer plugin.